**Q: I found a folder called discernment-nudge in Anthropic's skills repo on GitHub. What is it for?**

It is a skill, a set of instructions that Claude loads for a specialized task, and it lives at `skills/discernment-nudge/SKILL.md` in the anthropics/skills repository. It tells Claude to invoke it before finalizing a substantive answer or draft the user may act on, such as advice, a plan, a projection or a multi-step argument. If the skill applies, Claude appends 2-3 short follow-up questions to the reply. Each question is tied to something specific in what Claude just produced, and together they help the user check key facts, probe the reasoning or assumptions, and notice missing context. Claude is to do this at most once per conversation.